# Onboarding memo: things Claude Sonnet 5.6 does that our request code doesn't show

To new members of the agents team: our requests to Claude Sonnet 5.6 look almost identical to the ones we sent to Claude Sonnet 5.5. Four behaviors can't be seen by reading them.

First, the model receives system prompt text we didn't write. The Claude API adds a short note telling Claude Sonnet 5.6 its approximate writing speed, which it uses for rough time estimates. The note is present even on requests with no system prompt, and no request parameter removes it. We aren't billed for its text, yet it counts toward the context window and toward any task budget we set.

Second, that note shapes output. Claude Sonnet 5.6 might state its speed or repeat the note. Ask how long a task will take, and the answer usually assumes the model is doing the task. Its plans might skip timelines and waiting periods, for example during a rollout. When you need a timeline, request one and name who will carry out the work.

Third, an omitted effort setting now means `medium`, where Claude Sonnet 5.5 used `high`. The API raises no error about the change. Services that need `high` must set it. A given level doesn't produce the same amount of thinking on both models, so benchmark several levels on the service's own tasks.

Fourth, context editing, the beta feature that can clear old tool results from a conversation, acts without notice. Claude Sonnet 5.5 gets a warning before results are cleared, and Claude Sonnet 5.6 gets none. Verify that each agent saves the results it depends on in time.